**The `working`, `failed` and `stopped` states**

In Claude Code, `claude agents --json` reports a `state` for each background session in agent view (research preview). `working` means either that a turn is running or that the session is between steps of work it drives on its own, such as a `/loop` iteration or a wait on CI. The separate `status` field shows whether the process is `busy` at this moment. `failed` means the task ended with an error, and `stopped` means the session was stopped.